The Enterprise Frontier Safeguards (EFS, in beta) application on Claude Platform has three prerequisites. The applicant holds the Organization Admin role in the organization that applies, holds that same role in every organization already linked to it in the Verification Portal, and signs in with a work email address on the company's domain. Individual accounts are not able to apply.